Priya is adding Claude to a furniture retailer's help desk so that it drafts replies to customer emails. Her manager wants the most capable build possible, and she has to explain the trade-off before anyone writes code.

A feature built on Claude Platform can take one of three forms. A single request is one Messages API call with one answer back. A workflow is several requests, sent in an order that her code sets. An agent picks its own steps as it works.

The bigger builds often get better results, but they also tend to cost more and keep customers waiting longer. So Priya doesn't choose the largest option by default. She presents all three with that trade-off attached and plans to start with the single request, moving up only if a test shows it falls short.